# Checklist: the one-way steps in adopting a customer-managed key on Claude Platform

Several consequences of a customer-managed key (CMEK) can't be reversed. A CMEK is a key kept in your own key management service, which Anthropic uses to encrypt your data once you attach it to a workspace. Confirm each item before saving a key on a workspace.

- [ ] **This is the key the workspace will keep.** After attachment, you can't detach the key or replace it with another. Rotating the key material inside the same key is supported. Changing to a different key on Claude Platform means creating a new workspace.
- [ ] **The workspace won't need Legacy ZDR.** On Claude Platform, a workspace with a key attached can't switch to **Legacy ZDR**.
- [ ] **Access Transparency is acceptable here.** Attaching the key can turn on Access Transparency for the workspace, and you have no way to turn it off afterward.
- [ ] **You know which features go away.** A key turns off some features. Anthropic recommends checking which ones before you attach.
- [ ] **You know the key's coverage.** Anthropic also recommends reviewing what the key encrypts and what revoking or disabling it does.
- [ ] **Everyone with control of the key knows that deletion is final.** Deleting the key can't be undone.

One more item concerns timing. On a workspace that already handles requests, the key can need up to a day to take effect, so attach it before the workspace serves any traffic.